# Review Notes: Assumptions in a Subagent Status Dashboard

A teammate drafted the logic for a dashboard that tracks Claude Code subagents through the Agent SDK's task events. The draft read:

```text
1. Once an agent ID is completed or failed, freeze its row.
2. Treat any returned output as the final answer.
3. After our Stop button sends stop_task, Claude can message the agent to restart it.
4. A resumed agent starts from scratch with a new tool set.
```

**Rule 1 needs to change.** Completed and failed are not permanent states. Resuming a subagent launches another run with the same agent ID, so the agent appears as running again in the SDK's task events and in the Claude Code task list. The row has to accept that transition.

**Rule 2 misses a case.** A subagent that hits its `maxTurns` limit returns output that Claude Code marks as partial. Claude can resume that subagent to carry on, so the dashboard should not present the output as finished.

**Rule 3 is wrong.** An SDK `stop_task` request is a stop by the user, the same as pressing `x` in `/tasks`. Such a subagent doesn't auto-resume: Claude's message is refused, and Claude is informed that the agent was cancelled. The user can revive it by typing into its transcript while its row remains in the subagent panel. Only after that can a message from Claude auto-resume it again.

**Rule 4 is also wrong.** The resumed run retains the tool set from the place where the subagent first ran. It can also go on reading the prompt cache that the first run warmed.